**Our AI pilot went well, so I assume the company-wide rollout is mostly a formality. Am I right?**

No, at least not according to Anthropic. Its September 14, 2026 article "Deploying AI from pilot to production" states that a successful AI pilot doesn't guarantee successful deployment to the rest of an organization. To support the point, Anthropic cited Accenture's Pulse of Change report from July 2026, in which only 23% of C-suite leaders reported having achieved sustained, enterprise-wide impact with AI initiatives. The figure is Accenture's, and it reflects what those executives reported about their own AI initiatives.